**Self-test: five cases on Claude data residency**

Two terms recur below. *Inference geo*, set through `inference_geo`, is where the model runs. *Workspace geo* is where data is stored at rest and where endpoint processing occurs.

**Case 1.** An agent in Claude Managed Agents has no `inference_geo` in its model configuration. What decides its geography, and when can one session be given a different value?

*Answer:* The agent follows the workspace's default inference geo. A per-session override is passed at the moment the session is created.

**Case 2.** An administrator on Claude Platform on AWS looks for a way to pick the workspace geo before launching agents.

*Answer:* There is nothing to pick, because workspace geo is not configurable on that platform. Managed Agents sessions there run with workspace geo `"us"`. Data residency is available for both Managed Agents and the Messages API, with identical model lists.

**Case 3.** A developer on Claude Models on Google Cloud (Anthropic managed) wants to edit the workspace's default inference geo and then pin an agent.

*Answer:* The workspace's inference geo settings cannot be configured there, and neither can its workspace geo. Only the Messages API is listed for data residency on that platform; Managed Agents is not.

**Case 4.** Which platform lists data residency for an agent built on Claude Mythos Preview?

*Answer:* The first-party Claude API alone, where Claude Mythos Preview is covered for Managed Agents and for the Messages API.

**Case 5.** True or false: every `/v1/messages` request carrying `inference_geo` qualifies for zero data retention (ZDR) without conditions.

*Answer:* False. Such requests are eligible for ZDR, but restrictions apply to Covered Models.